To get a machine ready for building a Claude support chatbot in Python, confirm that the Python version is 3.10 or newer, and set an environment variable named `ANTHROPIC_API_KEY` to your Claude API key. Then add the needed packages:

```bash
pip install anthropic streamlit python-dotenv
```

These steps cover everything that Anthropic's customer support agent guide for Claude Platform lists as its prerequisites.